Taking payments for products, scheduling appointments, managing events, tracking customers, and updating a site's content and forms are all tasks that one Claude marketplace listing says a user can carry out simply by asking in chat. That listing belongs to the Wix connector, which presents these tasks as the way to run a business once its website exists.